So that a teacher's earlier remarks about students shape the tiered materials, Claude is instructed to search the chat before generating for mentions of WIDA levels, ELL (English language learner) levels, IEP goal areas, 504 accommodations and other specific needs. Any it turns up are worked into the tiers, most of all the one for students below grade level. No particular language is assumed: the wording is "home language" until the teacher names one. The scan happens quietly on every run, whether or not scope was already given, and Anthropic's k12-lesson-differentiation skill calls it the learner needs check.